A vendor of museum audio-guide software deploys its Rust backend wherever each customer works. Two customers use Claude on Google Cloud, one through the offering that Google manages and one through the offering that Anthropic manages. A third uses Microsoft Foundry. The developer expected one Google option to cover the first two.

The Anthropic Rust SDK (beta) treats these as three platforms, each with its own Cargo feature and its own module under `anthropic::platforms`:

- Claude Models on Google Cloud (Google managed): feature `vertex`, module `vertex`.
- Claude Models on Google Cloud (Anthropic managed): feature `google-cloud`, module `google_cloud`.
- Microsoft Foundry: feature `foundry`, module `foundry`.

Each feature is turned on with `cargo add anthropic --features <feature>`, for example `cargo add anthropic --features google-cloud`. For the Anthropic-managed offering, the feature name has a hyphen while the module name has an underscore.